Three common needs map to three optional settings when you configure an agent in the Claude Managed Agents beta. For bookkeeping, such as recording which team owns the agent, store any key-value pairs you like in `metadata`. For a statement of what the agent does, fill in `description`. For knowledge of a particular domain, delivered through progressive disclosure, attach Skills by listing them in the `skills` field.